**Entering records is only half my day. Can NumbersGame MCP handle the follow-up work too, like sending things to customers or cleaning up mistakes?**

Its Claude marketplace listing covers several such tasks beyond creating and updating QuickBooks Online and Xero records. For cleanup, NumbersGame MCP can void or delete "what shouldn't be there". For sending, it can email invoices, estimates and purchase orders to the customer. It can also apply credits, convert a purchase order to a bill, and attach supporting documents to any record. The listing names only those three document types for emailing, while attachments are described as working on any record.